The iteration loop in skill-creator, a skill in Anthropic's claude-plugins-official repository, has five steps. Claude applies its improvements to the skill. It reruns all test cases, including the baseline runs used for comparison, into a new `iteration-<N+1>/` directory. It launches the reviewer, `eval-viewer/generate_review.py`, with `--previous-workspace` pointing at the previous iteration. It waits for the user to review and say they are done. Finally it reads the new feedback, improves the skill again and repeats. For iteration N, from the second onward, the flag takes this form:

```bash
--previous-workspace <workspace>/iteration-<N-1>
```